# Comparison: Three Identifier Variables for Zoom Virtual Agent

Three environment variables in the Zoom plugin's virtual-agent skill share both the `ZVA_` prefix and the `_ID` suffix, yet they identify different things. The Zoom plugin is a partner-built Claude plugin in Anthropic's knowledge-work-plugins GitHub repository, and the skill's environment-variables reference divides its entries between a Web Embed Runtime group and a Knowledge Base API Automation group. The three identifiers fall across that divide.

| Variable | Group | What it identifies | When it applies | Marked optional |
|---|---|---|---|---|
| `ZVA_CAMPAIGN_ID` | Web Embed Runtime | A campaign | When switching campaigns programmatically | Yes |
| `ZVA_ENTRY_ID` | Web Embed Runtime | An entry ID path | When campaign mode is not used | Yes |
| `ZVA_KB_ID` | Knowledge Base API Automation | A knowledge base | For custom API sync | No such marking |

The first two rows belong to the web embed, and each has its own condition. `ZVA_CAMPAIGN_ID` serves code that changes from one campaign to another, whereas `ZVA_ENTRY_ID` serves an embed that runs without campaign mode. The reference labels both of them optional.

`ZVA_KB_ID` is listed with the automation variables rather than the embed variables, so the `ZVA_` prefix alone does not tell a reader which group a variable is in. Its value is the knowledge base ID, abbreviated KB ID, which a custom API sync uses. To find it, a developer opens the Knowledge Base settings in Zoom's AI Management.